A museum's audio-guide team has agents drafting exhibit scripts. The developer keeps a hand-made table of which jobs exist and what state each was last seen in, and after a server restart the table no longer matches reality.

Claude Managed Agents can answer both questions itself. A session is a run started from an existing agent, with an ID that begins `sesn_`. In the Python SDK, `client.beta.sessions.retrieve` takes a `session_id` and returns that session's details, among them `session.status` and `session.usage`. To see which sessions exist, call `client.beta.sessions.list()`.

```python
session = client.beta.sessions.retrieve(session_id="sesn_011CZxAbc123Def456")
print(session.status, session.usage)

sessions = client.beta.sessions.list()
```

After a restart, the app can list sessions to rebuild its overview and retrieve a single one when an editor opens that script's page. Both methods belong to the SDK's `beta` namespace.